The three-person team behind a Claude-based study-guide generator is signing a textbook publisher that will supply its own cloud storage for safety data. The founder starts blocking out calendar time, assuming her team will go through the publisher's safety reviews.

That work belongs to the publisher. With Enterprise Frontier Safeguards (EFS) on Claude Platform, when a customer holds its own bucket, the customer's team reviews that customer's Safety Cases. The developer's part is to send the publisher's traffic through a workspace linked to the publisher alone.

The founder should tell the publisher that its staff will do the reviewing, and should know what they will read. The publisher's team can open the Safety Cases and the bucket's Transcripts, which are readable copies of prompts and responses, and these show part of the developer's prompt and instruction text.